Lucia leads a three-person legal team at an agricultural equipment distributor. Her complaint about quick NDA reads is that reviewers skip the schedules and report findings she can't trace back to the text.

A saved Claude skill, meaning a stored workflow Claude runs on command, can build those checks in. An example skill, `/nda-first-review`, reviews an inbound NDA against the team playbook. Its first step reads the whole agreement, schedules included, as the receiving party. Then, for each playbook position, it quotes the clause with its section number, says whether the clause meets the position, and rates the risk. Lucia can create one like it by asking Claude to save her corrected review as a skill. The quotes and section numbers let her find each clause in the draft and confirm the wording.